**Bundling bucket storage for skills into the upgrade window**

It can look efficient to upgrade self-hosted Claude Managed Agents to 0.20.0 and move skills into a bucket during the same maintenance window. Doing both at once removes your way back, because 0.18.0 and every earlier release stop starting on a database after servers have used bucket storage with it. Upgrade first, decide that 0.20.0 is staying, and only then configure the setting responsible, `skills.store`.